# The two proxies in front of a Claude Code cloud session

A Claude Code cloud session is available on Pro, Max, Ultra and Team plans, and to Enterprise users whose seat includes Claude Code. When the session's environment is Anthropic-hosted, its virtual machine (VM) reaches the outside through two proxies with separate jobs.

The **GitHub proxy** carries GitHub operations and keeps your real GitHub credentials outside the VM. It works independently of the environment's network access level. Inside the VM, the git client holds a scoped credential; the proxy verifies that credential and swaps it for your actual GitHub token. API requests are treated similarly. Calls from the built-in GitHub tools, and from `gh` when it runs under the `proxy-injected` placeholder, leave with your real credentials substituted.

The **security proxy** is an HTTP/HTTPS network proxy for the VM's outbound internet traffic. It protects against malicious requests and provides rate limiting and abuse prevention.

One GitHub-related host belongs to the second proxy rather than the first. Committed files from public repositories arrive through `raw.githubusercontent.com`, and the security proxy handles that domain. Because it is on the default allowlist, those files remain reachable as long as the environment's network access allows that list.

Self-hosted environments work differently on both counts. Their sessions authenticate git operations with credentials that your deployment provides, and the options include per-session minted credentials and an opt-in to the same GitHub proxy. Their outbound traffic leaves through your own network boundary instead of the security proxy.